Fixing at the root is the recommended way to address a targeted failure behavior when hill-climbing a Claude-powered app, the practice of changing the app and re-running a fixed eval round by round. It takes one of two forms. The section that causes the behavior gets rewritten, or the rule or capability that is missing gets added. Rewording a line is the approach to avoid, because a change whose effect is smaller than the eval's noise floor, its chance variation, is kept or reverted mostly by luck.